`match result.result.type:` dispatches on the outcome of each result from the Claude API's Message Batches API in code written with the Anthropic Python SDK. The `match/case` syntax requires Python 3.10+. Earlier Python versions express the same branching with `if/elif` chains. In this example, `message_batch` is the object returned when the batch of asynchronously processed requests was created.

```python
import anthropic

client = anthropic.Anthropic()

for result in client.messages.batches.results(message_batch.id):
    match result.result.type:
        case "succeeded":
            print(f"[{result.custom_id}] Succeeded")
        case "errored":
            print(f"[{result.custom_id}] Errored")
        case "canceled":
            print(f"[{result.custom_id}] Canceled")
        case "expired":
            print(f"[{result.custom_id}] Expired - resubmit")
```